**Does Access Transparency recording depend on the Compliance API toggle?**

*Quick sanity check. We read Access Transparency events through the Activity Feed, so switching off the Compliance API must stop them from being logged too?*

It doesn't. For an organization enrolled in Access Transparency, the events keep being recorded while the Compliance API is off. What you lose is the ability to read them. After the Compliance API is turned back on, the Activity Feed (`GET /v1/compliance/activities`) returns them.

Ordinary Activity Feed activity works differently: it isn't recorded during the off period and can't be recovered. Also, a Claude Console organization with Enterprise Frontier Safeguards can't turn off the Compliance API itself, partly because Access Transparency needs it.